"Unshare" is the control that stops sharing a legacy artifact (an artifact made in a chat) on Claude Team and Enterprise plans. Reaching it takes two clicks. First, click "Share" in the upper right corner of the artifact. Then, in the Artifact shared modal, click "Unshare." Only the person who created a legacy artifact can unshare it.